**Does sending events to a Bedrock Managed Agents session start its sandbox? One of my calls waited a while and then failed.**

Yes, it tries to. A request to the beta Send Events endpoint on Amazon Bedrock (`POST /anthropic/v1/sessions/{session_id}/events`) attempts to start the session's sandbox when none is running. The one exception is a request made up entirely of `user.interrupt` events, which does not try to start it.

What you saw matches a session that has no S3 resource and no S3 skills folder. In such a session, the request can wait for the sandbox and can fail if the sandbox does not start. A session with an `s3_mount` or `s3_object` resource behaves differently: the request does not wait, and it succeeds even when the sandbox does not start.